**Input climbs to 13,000 tokens while the deduction stays near 7,000**

By the third request of Anthropic's sample audit loop, the client is sending about 13,000 input tokens, up from about 7,800 on the second and about 20 on the first. The deductions for those requests, in order, are 5,000, 6,800 and 7,200. Summed, the client transmitted around 20,820 tokens and 19,000 were counted. The gap appears because a task budget (`task_budget`, Claude API beta, `task-budgets-2026-03-13`) includes tokens Claude generates and skips history that is merely resent.